**Q: My own preview shows up fine in my Win32 Zoom Video SDK app, but I'm stuck on the next part. How do I get the other participants' video onto the screen?**

Subscribe to each remote user's canvas through the Canvas API, so the SDK renders directly to your window handle (HWND). In the Zoom plugin's UI Integration Guide for Zoom Video SDK Windows (anthropics/knowledge-work-plugins), the app gets the session with `getSessionInfo()`, walks `getRemoteUsers()` with `GetCount()` and `GetItem(i)`, fetches each user's `IZoomVideoSDKCanvas*` with `GetVideoCanvas()`, and calls `subscribeWithView`.

```cpp
IZoomVideoSDKSession* session = m_pZoomSDK->getSessionInfo();
IVideoSDKVector<IZoomVideoSDKUser*>* userList = session->getRemoteUsers();

for (int i = 0; i < userList->GetCount(); i++) {
    IZoomVideoSDKUser* user = userList->GetItem(i);
    IZoomVideoSDKCanvas* canvas = user->GetVideoCanvas();
    
    // SDK renders remote video directly to HWND
    canvas->subscribeWithView(hwnd, ZoomVideoSDKVideoAspect_Original, ZoomVideoSDKResolution_Auto);
}
```

`m_pZoomSDK` is the app's `IZoomVideoSDK*` pointer, and `hwnd` is the remote video panel's handle.